`ThinkingDisplayMode` holds the display mode for extended thinking in the Claude API Rust SDK (the `anthropic` crate, in beta). Its `Summarized` variant asks for summarized thinking. The value is passed to `.display(...)` on the adaptive thinking config, `ThinkingConfigAdaptive`, and both types are imported from `anthropic::types::messages`. Which thinking settings are accepted depends on the model.

```rust
use anthropic::types::messages::{ThinkingConfigAdaptive, ThinkingDisplayMode};

let params = params
    .thinking(ThinkingConfigAdaptive::new().display(ThinkingDisplayMode::Summarized));
```